**Inherited-values channel reads in the Claude Tag API**

An inherited-values read is a request for one Slack channel with `include_inherited` set to `true`. The Claude Tag API (beta, Claude Enterprise organizations only) answers with two objects that share the same keys. `settings` gives the value that applies in the channel. `sources` says, per setting, where that value comes from: the channel, its workspace, the organization's Slack defaults set in claude.ai, or the built-in value.

```json
"settings": { "reply_mode": null },
"sources": { "reply_mode": { "type": "default" } }
```

In this excerpt no level sets `reply_mode`, so the built-in value applies.